Finding out what exists in an SAP HANA database and then examining one object closely are different jobs. A list of tables, views, procedures, functions or schemas comes from tools in the schema exploration category. A look at columns, at a view's definition or at a procedure's parameters comes from tools in the object inspection category. The Claude Code plugin that provides both sets is SAP HANA CLI.